**Q: How does Claude's computer use toolset express a ctrl+shift click? I assumed it would need `hold_key` first.**

The click carries its own modifiers. In `computer_toolset_20260801`, the five click members (`left_click`, `right_click`, `middle_click`, `double_click`, `triple_click`) share two optional inputs:

- `coordinate`: `[x, y]`. When it's omitted, click at the current cursor position.
- `text`: modifier keys, one of `shift`, `ctrl`, `alt`, `super` (the Command or Windows key), or a `+`-joined combination.

```json
{
  "type": "tool_use",
  "id": "toolu_...",
  "name": "left_click",
  "toolset_name": "computer",
  "input": { "coordinate": [500, 300], "text": "ctrl+shift" }
}
```

`hold_key` keeps a key down for a set duration. Modifiers in `text` differ: they stay down only for the length of that one click, or that one scroll.